**Q: Can I generate the system card links for Claude Opus 4.x versions from a template instead of hardcoding each one?**

Yes, for five specific versions. The system cards, which hold Anthropic's detailed model documentation, follow one pattern for Claude Opus 4.1, 4.5, 4.6, 4.7 and 4.8: `https://www.anthropic.com/claude-opus-4-N-system-card`, with N equal to 1, 5, 6, 7 or 8. In Python:

```python
for n in (1, 5, 6, 7, 8):
    print(f"https://www.anthropic.com/claude-opus-4-{n}-system-card")
```

Every resulting card documents a single model, so N = 7 gives the Claude Opus 4.7 System Card. Use that explicit list, not a continuous range, because the listed cards skip 2, 3 and 4. The template also doesn't extend to the Claude 4 System Card, which is at https://www.anthropic.com/claude-4-system-card.